**Preparing for a growth conversation**

Lena, a junior data engineer, has a meeting with her manager next week about her progress. She wants to gather the goals she set, the comments she has received, and her employment paperwork in one sitting. Her company uses Remote for global employment.

The Remote MCP connector, which connects AI tools to Remote's employment infrastructure, includes three tools for career development and documents in its Claude marketplace listing on claude.com:

```
list_employee_career_goals
list_career_feedback
list_employee_documents
```

Each name matches one thing on Lena's list: `list_employee_career_goals` for goals, `list_career_feedback` for feedback, and `list_employee_documents` for documents. Remote's listing says the connector supports querying workforce data in natural language, so she could ask for these in everyday words. The connector is added to Claude through the "Add to Claude" option on its listing.